**Q: I'd like to standardize on one admin credential for our Claude Console org. Key or `org:admin` token: what do I lose either way?**

Both manage the whole organization, but each lacks something the other has.

Choose only the **Console Admin API key** and you give up two things. The key can't manage service accounts and federation, and by default it can't perform sensitive actions, such as inviting members. A token with the `org:admin` scope handles both.

Choose only the **`org:admin` token** and you give up one thing: reading the Compliance API's Activity Feed, which works with the key and not with a token.

If your automation both reads the Activity Feed and manages service accounts, it needs both credentials.